Self-hosted sandboxes for Claude Managed Agents, announced in public beta at Code w/ Claude London 2026, move tool execution to an environment that the customer configures. That environment can be the customer's own infrastructure or a managed provider like Cloudflare, Daytona, Modal or Vercel. The agent loop, which handles orchestration, context management and error recovery, stays on Anthropic's infrastructure.